Costume inventory for a community theatre lives in Notion, and a volunteer wants an agent to update it without the key ever being readable in the agent's workspace. A Claude Managed Agents vault (beta, header `managed-agents-2026-04-01`) handles this: an `environment_variable` credential puts a placeholder in `NOTION_API_KEY` and substitutes the secret at egress. With the Python SDK and an existing `vault`:

```python
env_credential = client.beta.vaults.credentials.create(
    vault_id=vault.id,
    display_name="Notion API key for sandbox",
    auth={
        "type": "environment_variable",
        "secret_name": "NOTION_API_KEY",
        "secret_value": "ntn_your-secret-here",
        "networking": {"type": "limited", "allowed_hosts": ["api.notion.com"]},
        "injection_location": {"header": True},
    },
)
if env_credential.auth.type == "environment_variable":
    location = env_credential.auth.injection_location
    print(f"header: {location.header}, body: {location.body}")
```

The output is `header: True, body: False`, since the response always carries both resolved values. The session's environment must also allow `api.notion.com`, and self-hosted sandboxes aren't yet supported for this credential type.